Copying and renaming files before every report has become a chore for the maker of a houseplant-diagnosis app. Her harness writes one YAML file per test case, and she has been reshuffling them by hand to imitate the folder structure that the report builder expects.

That imitation is unnecessary. In Claude Platform's hillclimb eval tooling, the built-in adapter (the code that reads a run directory) serves data laid out like `.claude/hillclimb/<flow>/`. Any other layout takes two steps. First, she writes a function that reads the YAML files as they are and returns a dict matching the hillclimb state schema (v2), including the required `metrics`, `variants` and `examples`. Second, she passes that dict to the renderer directly:

```
render.render(state)
```

The script `build-report.mjs` contains the one-liner to follow. Each entry in `examples` needs `id`, `prompt` and `results`, where `results` maps each variant id to its list of graded runs.